A team building a live dashboard for a warehouse robotics agent wants supervisors to watch what the agent is doing without being able to steer it. They expected to need a separate permission for each view.

On Claude Platform on AWS, every API route maps to an AWS IAM action in the `aws-external-anthropic` namespace, and one action, `GetSession`, covers reads beneath a Claude Managed Agents session. It authorizes `GET` on these paths under `/v1/sessions/{id}`:

- `/events` and `/events/stream`
- `/resources` and `/resources/{id}`
- `/threads` and `/threads/{id}`
- `/threads/{id}/events` and `/threads/{id}/stream`

The team grants `aws-external-anthropic:GetSession` to the dashboard's IAM principal, and both the history view and the live stream are authorized. In AWS CloudTrail, all eight of these calls have the event type Data.